The VideoDB connector lets Claude edit and reframe videos. According to its marketplace listing, it trims footage, adds text, images or existing audio tracks, and reframes video for Shorts and Reels. The edited result is available in two forms: the user can stream it or request an MP4 export.